A technical writer at a software company is reviewing the guidance Claude works from in Slack. She wants to know whether more than one place adds text to it, and in what order.

In the Anthropic Terraform provider, the `anthropic_beta_claude_tag_slack_workspace` resource reports this in `sources.instructions`. The read-only `sources` attribute says which settings level each setting comes from. For `instructions`, the answer is a list, since text from several levels can be joined together. The list holds every settings level that contributes text to `instructions`, with the broadest level first, and its order is the order in which the text is joined.

The writer reads the list from top to bottom to see whose wording comes first and whose follows. An empty list means that no level contributes any instructions.